Clio is one example of a wider practice at Anthropic: aggregated, privacy-preserving analysis of data. That practice has two goals for insight, which are the real-world impacts of AI systems and the usage patterns of Anthropic's products. Anthropic pursues both while maintaining user privacy and keeping sensitive information confidential. Clio illustrates the approach by surfacing trends and behaviors without compromising individuals or customers.